**PCB Checker for KiCad: an overview**

PCB Checker for KiCad is a plugin offered in the Claude marketplace on claude.com. Its purpose is to check a KiCad PCB (printed circuit board) layout or schematic at the stage before the physical board is ordered.

The marketplace listing describes two kinds of work. The first is checking. Claude runs the rule checks that belong to KiCad itself, then tells the user what needs fixing and where the problem is. Because the checks are KiCad's own, Claude's part as the listing presents it is to run them and turn the results into fixes tied to locations in the design.

Exporting is the second kind of work. The listing says Claude can produce Gerber and drill files, a PDF of the schematic, a picture of the board, or a parts list from the KiCad design.

Two components ship with the plugin. One is Pagespool for KiCad, which connects to api.pagespool.com. The other is named kicad-checks. A user who adds PCB Checker for KiCad to Claude from its marketplace page gets both of these, since the listing names them together under what the plugin includes.